Writing an agent deployment in Terraform means putting values inside nested objects. The agent ID sits two levels deep, a user message holds a `content` list whose text block nests `text` inside `text`, and the cron expression and timezone go under `cron`. These three shapes come from the documented example of `anthropic_beta_deployment` in the Anthropic Terraform provider, where the IDs, name and prompt are only samples. Here `...` stands for a real ID or prompt:

```terraform
agent          = { agent = { id = "..." } }
initial_events = [{ user_message = { content = [{ text = { text = "..." } }] } }]
schedule       = { cron = { expression = "0 9 * * 1-5", timezone = "America/Los_Angeles" } }
```